**Q: A teammate says the session, agent, and environment IDs that self-hosted Claude Managed Agents sends to the Claude API are pure random noise that reveals nothing. True?**

Not quite. The IDs in `anthropic-managed-agents-session-id`, `anthropic-managed-agents-agent-id`, and `anthropic-managed-agents-environment-id` hold no name and no content, so your teammate is right on that point. However, each ID encodes the time when your server created it.

The IDs also serve a purpose: with these headers, Anthropic can attribute usage to a session, an agent, or an environment. The server sends them on model calls only when the Claude API is the inference provider, meaning the service that answers those calls.